The training coordinator at a museum foundation knows that her colleagues skip written guides but will sit through a presentation. She wants sessions about Claude for several audiences: an administrator, brand-new users, staff who only ever type questions into a chat box, and the IT contractor.

Four webinars for nonprofits on claude.com line up with those groups, and the Claude for nonprofits collection on Claude Academy links to them:

- "Claude for nonprofits: an admin's guide to data handling and AI policy"
- "Claude for nonprofits: a staff guide to making Claude useful on day one"
- "Claude for nonprofits: moving your workflow beyond chat"
- "Claude IT setup for nonprofits"

She can send the first to the administrator, the second to newcomers, the third to the chat-only users and the fourth to the contractor. Each link opens claude.com in a new tab.